An install or update of Claude Code under npm 12 can finish while leaving `claude` without its native binary. The reason is that npm, from version 12 on, skips install scripts by default, and Claude Code's postinstall step is what puts the binary in place. Where an organization restricts install scripts, check with it before going further. Otherwise, for a global install, quit Claude Code and reinstall with the script permitted through `--allow-scripts`:

```bash
npm i -g @anthropic-ai/claude-code --allow-scripts=@anthropic-ai/claude-code
```